A contracts administrator gets a clean result on a confidentiality agreement, yet one clause still puzzles him, and he is unsure whether he may simply trust the rating. The `/triage-nda` skill in the Legal plugin of Anthropic's knowledge-work-plugins repository addresses this directly. It tells Claude always to note that the triage is a screening tool and that counsel should review any items the user is uncertain about.

The word "always" makes the note unconditional, so it applies whether the non-disclosure agreement is classified GREEN (standard approval), YELLOW (counsel review) or RED (full legal review). It matches the skill's statement that Claude assists with legal workflows but does not provide legal advice. For the administrator, the step is to send the puzzling clause to counsel.